**I've been treating `role` in a failed bucket check as my end customer's permission level. Is that right? Sometimes it comes back null.**

No, it describes Anthropic's side. In the beta Google-managed data controls of the Claude API (a user profile's key and bucket settings for Claude on Google Cloud's Agent Platform), a failed storage check can concern one of the accounts Anthropic uses to reach the customer's Cloud Storage bucket. In that case `role` gives that account's kind of access: `ingest`, `read`, `maintenance`, `media_erasure` or `verify`. On any check that isn't about one of those accounts, `role` is `null`, which is why you sometimes see it empty. Anthropic may add values, so write code that tolerates a role it doesn't recognize.